# What Claude Tag is and where its work runs

Claude Tag is Claude working inside a team's Slack channels. Its setup is done by an organization Owner, who gives Claude its own accounts to the tools the team uses. Because of that, Claude arrives in a channel already able to act, and any member of the channel can tag it into a problem without configuring anything first.

A message reaches Claude in two stages. A tag at the top level of a channel, outside any thread, is picked up by the channel's own session. If the task calls for investigation, for tools, or for a longer exchange, it gets a working session in a thread under that message. From that point on, the thread is bound to its own session.

The work itself happens in an ephemeral cloud sandbox. It does not run on the local machine of the person who typed the request. When Claude has worked through the task, it posts the result back into the Slack conversation, so everyone in the channel can see the outcome, use it, and build on it.

Access follows the channel. The systems that a channel session can reach are set for each Slack channel, and the session works through that channel's connections. Suppose a member of `#launch-week` asks what is still open for a launch. Claude reads the channel's open threads in a sandbox built for that thread, and it reaches the launch plan through the Drive connection that belongs to `#launch-week`.